**Implementing `call_tool()` in a Python MCP client**

`call_tool()` is the method of a custom Python client class for the Model Context Protocol (MCP) that executes a specific tool on the MCP server. It takes `tool_name`, a string, and `tool_input`, a dict of input parameters provided by Claude. It hands both to the session, the MCP Python SDK's connection to the server, and returns the result, typed as `types.CallToolResult | None`.

```python
async def call_tool(
    self, tool_name: str, tool_input: dict
) -> types.CallToolResult | None:
    return await self.session().call_tool(tool_name, tool_input)
```